**I changed our channel's model in Claude Tag. Do the threads already running stay on the old one until they end?**

Usually not. New sessions begin on the new model, and a thread that is already underway moves over at the next message anyone posts in it. The exception is a thread where someone has already had Claude switch models; changing the scope's **Model** setting doesn't move that thread.

To check, read the footer of Claude's reply in Slack. Every reply names the model that handled it, so a new message in the channel confirms what the scope is running.